Telling a missing CUDA install from a version mismatch takes two views of the machine. The shell commands `nvidia-smi` and `nvcc --version` show the system CUDA, while `torch.cuda.is_available()`, `torch.__version__` and `torch.version.cuda` report what PyTorch sees and which versions it carries. These are the checks that the scvi-tools skill in Anthropic's bio-research plugin prescribes, in its troubleshooting guide, for the case where scvi-tools detects no GPU.